Besides its endpoint documentation, the Voila API plugin for Claude bundles scripts written for Node.js and for Python. According to the plugin's listing in the Claude plugin marketplace, these scripts let users query live courier data and field requirements directly. The plugin as a whole is an integration guide for The Despatch Company's Voila API.